**Getting into the Console for the first time**

A developer making a sports-commentary summarizer has completed the organization form and accepted Anthropic's terms. She now looks for a login screen where she can enter her email address, and she can't work out how to get in.

Email sign-in isn't available for an organization on Claude Models on Google Cloud (Anthropic managed), the Claude API run by Anthropic. Entry starts at the Claude page in the Google Cloud console. Once her Anthropic organization is active, the button there changes to **Open Claude Console**.

Clicking it makes Google Cloud check her IAM access. Her browser is then redirected to `platform.claude.com`, where she is signed in to the new organization. Among the predefined IAM roles, only `roles/claude.admin` on the project lets her open the Claude Console, so she needs that grant if she relies on a predefined role.